# Code review: bulk invites with the Admin API

The script under review invites a new team to a Claude Console organization, using the Admin API through the Anthropic Python SDK.

```python
client.beta.organization.invites.create(email=lead_email, role="admin")
for email in team_emails:
    client.beta.organization.invites.create(email=email, role="developer")
```

**Line 1: `admin` isn't an option here.** For Console organizations, API invites take `user`, `developer`, `billing`, or `claude_code_user`. The `admin` role is granted only in the Console, so invite the lead with an accepted role and have an existing admin do that part there. Note for the offboarding script too that `client.beta.organization.users.remove()` offboards members but can't remove admins.

**Line 3: start lower.** The recommended practice is to bring new members in as `user`. That role gives access to the Console and the playground but no API keys. Anyone who later needs more can be promoted with `users.update()`, which changes the organization role of a person who has accepted.

**Missing: follow-up on unanswered invites.** Invites last 21 days and then expire, and the script never checks on them. Add a status pass with `invites.list()`, which returns every invite in the organization. If an address was wrong and the invite is still pending, `client.beta.organization.invites.delete()` revokes it.

Suggested revision:

```python
for email in [lead_email, *team_emails]:
    client.beta.organization.invites.create(email=email, role="user")

for inv in client.beta.organization.invites.list(limit=100):
    print(inv.email, inv.role, inv.status, inv.invited_at)

# Later, for one person who has accepted and needs more access:
member = next(iter(client.beta.organization.users.list(email=lead_email)), None)
if member:
    client.beta.organization.users.update(member.id, role="developer")
```